**Getting a skill folder ready for upload to Claude**

To hand Claude a skill you wrote (a folder containing `SKILL.md` instructions and optional scripts), first compare two names: the folder's name and the `name` value in the `SKILL.md` frontmatter. They must match. Next, package the folder so that it sits at the root of the archive, with its files one level down. For a skill called `my-skill`, the paths inside the archive look like `my-skill/SKILL.md` and `my-skill/scripts/`. The result is a ZIP file, here `my-skill.zip`, ready to upload to Claude.